**`session_id` on the Claude Agent SDK result message**

`message.session_id` on the result message holds the session ID that a later Claude Agent SDK `query()` passes as `resume`. Capture it inside the loop that iterates over the query's messages. TypeScript recognizes the result message by `message.type === "result"`, and Python by `isinstance(message, ResultMessage)`; the field is spelled `session_id` in both languages. Connection or process failures yield no result message, so in those cases the loop captures no ID.

```typescript
if (message.type === "result") {
  sessionId = message.session_id;
}
```

```python
if isinstance(message, ResultMessage):
    session_id = message.session_id
```